`xhigh` and `max` effort change Claude Sonnet 5.5 in several ways. Thinking and replies become much longer. The `between_tools` thinking setting is rejected, which leaves no way to turn off up-front thinking. Once a task is complete, the model can begin review and verification rounds of its own, sometimes using subagents when the harness supplies them, and can fix related problems it spotted. Reserve both levels for work where you have measured a quality gain. Routine jobs belong at `high` or below, where such self-started review is rare.